A developer who joins one of the Model Context Protocol (MCP) maintainer groups holds that place personally, not on behalf of the company that employs them, and no fixed term brings it to an end. Getting there depends on merit: the individual first has to show expertise and alignment with where MCP is heading. These rules govern membership in the MCP maintainer groups.